**I added `prompt=login` and then tried `max_age` so users would be forced to log in to Claude again, but nothing changes. What am I doing wrong?**

Your request isn't the problem. With signing in with Claude, which is in beta, neither `prompt=login` nor `max_age` makes the person sign in to Claude again, so adding them won't trigger a fresh login.

What you can do is find out how recent the person's login is. Read the `auth_time` claim in the ID token, which tells you when they last signed in. You get an ID token only when the request's `scope` includes `openid`, so keep that scope in the request if you plan to look at `auth_time`.